An engineer reviewing a chart script that Claude wrote in her project notices a full filesystem path near the top and wonders why it is not a short relative one. The graphing skill in the claude-tag-data-viz plugin (anthropics/claude-tag-plugins) has Claude load its helper module, `chartkit`, by adding the skill's `scripts/` directory to `sys.path`. That path must be absolute, because Claude's working directory is the user's project, not the skill's folder. The skill's examples write it as `/path/to/graphing/scripts`, and the real path is substituted in:

```python
import sys
sys.path.insert(0, "/path/to/graphing/scripts")
import chartkit as ck
```

After that import, the primitives are available under the `ck` name, such as `ck.theme()` and `ck.finish(...)`.